**Network access in a Claude Code cloud environment**

A cloud environment's network access setting is a second place where a domain must appear when a Claude Code cloud session's network blocks it. A WebFetch allow rule such as `WebFetch(domain:example.com)` isn't sufficient on its own in that case. Keep the allow rule, and also add the domain to the network access of the cloud environment that the session runs in.